**A 400 error, or JSON with no citations**

Two symptoms show up when a developer expects cited sources inside schema-constrained JSON from Claude. With citations switched on, the Claude API rejects the request with a 400 error. With web search, the call goes through, yet no citations appear in the JSON. Both involve JSON outputs (`output_config.format`), which are incompatible with the citations feature because strict schema constraints conflict with placing citation blocks between pieces of text.